**Q: I did log in to Claude Code with my claude.ai account, so my subscription should be what it uses. Why does `/schedule` still refuse to work?**

Logging in isn't enough if another credential outranks that login. The `/schedule` command for cloud scheduled tasks requires a claude.ai subscription login, and three settings take precedence over it:

* `ANTHROPIC_API_KEY` set in your shell
* `ANTHROPIC_AUTH_TOKEN` set in your shell
* `apiKeyHelper` set in `settings.json`

Remove whichever of these is present. If you use an Anthropic profile or federation credential, switch that off as well, because `/schedule` is unavailable with those credentials. Should the command stay unavailable afterward, look at other causes, such as being inside a cloud session or an organization policy that disables cloud sessions.